`ErrorInfo` is real Glean's structured error body. According to the API reference of the enterprise-search skill in Anthropic's claude-tag-plugins repository, it is returned for `403` and `422` responses on the `/search` endpoint. The object holds an `errorMessages` array whose entries each carry a `source` field and an `errorMessage` field:

```json
{"errorMessages": [{"source": "...", "errorMessage": "..."}]}
```